**Requirements for the Claude Security GitHub Actions job**

The GitHub Actions job of the Claude Security plugin for Claude Code can't sign in with a paid plan. Running it takes a GitHub-hosted Linux runner on GitHub.com, plus Anthropic API access or a third-party provider. The plugin's GitHub Actions guide, kept with the `claude-security` plugin in the `anthropics/claude-plugins-official` repository, explains how to add the workflow and create a credential for this job alone. Use the job only where you trust everyone who can push.